photo-restoration is a component of the Photo Restoration plugin in the Claude marketplace. Its description says to use it whenever the person asks for a restored photo. The description also gives example requests that call for it: "photo restoration", "restore old photos" and "repair damaged photo". The component delivers the restored photo as a finished file with Photo Restoration by MegaScenes.